# How to move an Amazon Bedrock integration to Claude Sonnet 5.6

These steps apply to Messages API code that reaches Claude through Amazon Bedrock.

**1. Set the Bedrock model ID.** Use this value:

```text
global.anthropic.claude-sonnet-5-6
```

It differs from `claude-sonnet-5-6`, the ID used on the Claude API and on Claude Platform on AWS.

**2. Find out which endpoint you call.** The ID above is for `bedrock-runtime`, the endpoint behind the `InvokeModel` and `Converse` APIs. An application that calls `bedrock-mantle` should look at that endpoint's list of supported models. When Claude Sonnet 5.6 is missing from the list, call `bedrock-runtime` instead.

**3. Review your features before changing endpoints.** List the features that the application depends on, token counting for example, and confirm support for each one. Do this ahead of the switch.

**4. Decide how requests are routed.** The first part of the ID is a routing prefix. With `global`, AWS may route your requests worldwide. Keeping requests inside a single geography takes that geography's prefix instead. Look up the prefixes that Claude Sonnet 5.6 takes before you switch, since the one you use today might not be among them.

**5. Update the layers between your code and Bedrock.** Some frameworks and gateways adapt each request based on the model ID. If yours does, move to a release that knows the new ID; otherwise it might pass along settings that Claude Sonnet 5.6 rejects. If your code refers to models through SDK constants, install the latest version of your SDK to get the constant for Claude Sonnet 5.6.